# Reviewer's Briefing: What an MCP-Backed Command File Should Contain

This briefing is for anyone reviewing a Claude Code plugin command that manages records through MCP (Model Context Protocol) tools. The criteria come from the tool-usage guide in the mcp-integration skill of Anthropic's plugin-dev toolkit.

**Frontmatter and layout.** In the guide's CRUD pattern, named for create, read, update and delete, the `allowed-tools` field pre-allows the server's `create_item`, `read_item`, `update_item` and `delete_item` tools under their full names, for example `mcp__plugin_api_server__create_item`. The body has a separate section for each operation. Deletion is the one step that must ask for confirmation first.

**Input checks.** Look for validation ahead of the tool call. The guide's sample checks are a non-empty title, a supplied workspace ID and a due date in YYYY-MM-DD format. A failed check leads to asking the user for the missing data. A passed check leads to the call itself, with tool errors handled gracefully.

**Success output.** After a call works, the command should extract the relevant data from the response and format it for display. It should also confirm the outcome and include relevant links or IDs.

**Documentation.** The file should list its tools, say what each is for and note prerequisites. The guide's Asana example reads:

```markdown
## MCP Tools Used

This command uses the following Asana MCP tools:
- **asana_search_tasks**: Search for tasks matching criteria
- **asana_create_task**: Create new task with details
- **asana_update_task**: Update existing task properties

Ensure you're authenticated to Asana before running this command.
```